**Q: What's the setting to force one effort level on all our Claude Code users, and does version matter?**

The setting is `lockedEffortLevel`. An admin adds it to the organization's managed settings, the `managed-settings.json` file, and gives it the effort level that everyone should use. Anthropic's example in the Claude changelog entry of Dec 8, 2026 sets it to `high`:

```json
{
  "lockedEffortLevel": "high"
}
```

With that entry in place, everyone in the organization works at high effort in Claude Code. To lock a different level, put that level in place of `high`.

Version does matter. The lock works in Claude Code 2.1.340 and later, so check that your users run at least 2.1.340.